"Model IDs and versioning" and "Model deprecations" are both Claude Platform pages about Claude models, and they do different jobs. The first explains how model IDs, aliases, and pinned snapshots work. The second gives the lifecycle status and retirement commitments of every Claude model. For Claude Sonnet 5, a question about how the ID `claude-sonnet-5` works belongs to the first page, and a question about its legacy status belongs to the second.